**Q: Google-managed Claude on Google Cloud: fast requests succeed, yet the standard-speed retry after a refusal fails with a 400. Our client attaches `fast-mode-2026-02-01` to everything. Related?**

A: Yes, and the fix is to stop sending that beta. On Claude Models on Google Cloud (Google managed), a standard-speed request that carries the `fast-mode-2026-02-01` beta returns a 400 error. With client-side fallback, putting the beta on the original fast request causes the same trouble, because the SDK middleware's retry would send it again.

Removing it costs you nothing on that platform, since fast mode doesn't need the beta there. The advice covers both client-side fallback and a retry that you write yourself. It is specific to the Google managed offering.